**`CLAUDE_CODE_FORK_SUBAGENT` in Claude Code**

`CLAUDE_CODE_FORK_SUBAGENT` turns fork mode off in Claude Code when it is set to `0`:

```text
CLAUDE_CODE_FORK_SUBAGENT=0
```

Fork mode is what lets Claude start a fork, a subagent that inherits the entire conversation, on its own. With the mode off, you can still start a fork yourself with `/subtask` followed by a task. When agent view is turned off, `/subtask` isn't available and `/fork` starts the forked subagent instead.